**Q: Do I have to draft my slides in a chat window and then copy everything over to PowerPoint by hand?**

No. Claude for PowerPoint, also called Claude in PowerPoint, lets you build and edit presentations without leaving the PowerPoint app. The work stays where the deck is, so there is no separate step of moving text from another window onto your slides. You describe what you need, and Claude generates the slides. Editing is covered as well as building: if you want the content of a slide changed, that also happens inside PowerPoint. For someone whose goal is a finished presentation and who already works in PowerPoint, Claude for PowerPoint is the product that fits.